Two directories sit side by side on a wedding planner's server, one for the version in use and one unpacked for the upgrade. The developer of its vendor-matching agent has to replace the sample server API key of self-hosted Claude Managed Agents, which blocks upgrades from 0.17.0 or earlier, and isn't sure which directory to touch.

On Docker Compose, set the key from `openssl rand -hex 32` as `CMA_SERVER__API_KEY` in both the old and the new `.env`. Run commands in the running release's Compose directory, which is the new one after an upgrade.

First stop clients and your own workers, and wait 1 minute longer than `CMA_SANDBOX_MAX_IDLE` in the running release's `.env` so that sandboxes save their memory store files. The default wait is 2 minutes. Once the key is set, save the logs and restart:

```bash
docker compose logs --no-color > incident.log
docker compose up -d
```